**Nobody's told me yet exactly what our Managed Agents agent will be asked to do. Should web access be on, just in case?**

Leave it off. In Claude Managed Agents (beta `managed-agents-2026-04-01`), `enabled` should be true on `web_fetch` or `web_search` only when the job, as it has been described, needs the web. An open-ended or general-purpose job doesn't meet that test, so both tools stay disabled in the `agent_toolset_20260401` entry of the agent's `tools` array:

```json
"configs": [
  { "name": "web_fetch", "enabled": false },
  { "name": "web_search", "enabled": false }
]
```

Tell whoever will use the agent how to switch web access on: change `enabled` to true on the tool's entry. That change is appropriate once the job description itself calls for fetching pages or searching the web.